**Questions about time and counts in Sentry's REST API**

These answers follow the endpoint reference of the `sentry-api` skill in Anthropic's claude-tag-plugins repository.

*How are a project's event counts charted over time?*
Call the project's `stats/` endpoint. `stat` picks `received`, `rejected` or `blacklisted` events, `resolution` is `10s`, `1h` or `1d`, and `since` and `until` are also accepted. With the example slugs `acme` and `backend`:

```
GET /api/0/projects/acme/backend/stats/?stat=rejected&resolution=1h
```

*Does a single issue come with a time series?*
Yes. `GET /api/0/organizations/{org}/issues/{issue_id}/` includes `stats` with 24h and 30d series.

*How does issue search express dates and frequency?*
It uses the same grammar as the Sentry UI, with terms such as `firstSeen:>2024-01-01`, `lastSeen:-24h`, `age:-24h` and `timesSeen:>100`. The remaining terms are not about time. `is:` takes `unresolved`, `resolved`, `ignored`, `assigned`, `unassigned` or `for_review`; `level:` takes `error`, `warning` or `info`; `assigned:` takes `me`, `user@x` or `team:slug`; and `release:` takes a version or `latest`. Also available are `environment:<env>`, `has:<tag>`, `!has:<tag>`, arbitrary `tagKey:tagValue` pairs and free text, which searches messages.

*Which units apply when ignoring an issue?*
The `statusDetails` object in an issue update uses minutes for `ignoreDuration`, `ignoreWindow` and `ignoreUserWindow`, and plain numbers for `ignoreCount` and `ignoreUserCount`:

```json
{"status":"ignored","statusDetails":{"ignoreDuration":60}}
```

*What do the resolve options use instead?*
They refer to releases or commits: `{"inRelease":"ver"}`, `{"inNextRelease":true}` or `{"inCommit":{"repository":"o/r","commit":"sha"}}`.